**I'm looking through the Crustdata plugin's tools in Claude. Is there only one for enriching a person's details?**

No, there are several. The Crustdata plugin for Claude includes these tools for people enrichment and identification, where enrichment means adding details about someone:

```
crustdata_people_enrich_v2
crustdata_people_contact_enrich
crustdata_batch_person_contact_enrich
crustdata_person_identify
crustdata_github_enrich
```

The naming isn't uniform across the group. Two names use `people` (`crustdata_people_enrich_v2` and `crustdata_people_contact_enrich`), two use `person` (`crustdata_batch_person_contact_enrich` and `crustdata_person_identify`), and `crustdata_github_enrich` uses neither. Of these five, only `crustdata_people_enrich_v2` ends in `_v2`.